**Reading the model or session cost for a status line**

To print the current model or the session's cost above the message box in Claude Desktop on third-party (3P), read standard input, where the app sends a single JSON line:

```json
{"session_id":"local_1f0c2a9e-7b3d-4c58-9a16-5e2d8b40c7f3","model":{"id":"claude-sonnet-5","display_name":"Claude Sonnet 5"},"cost":{"total_cost_usd":1.24}}
```

Expect `model` or `cost` to be absent at times, because fields without a value are omitted. Skip unfamiliar fields, since newer versions of Claude Desktop can add them. None of these values should ever be used to construct a file path. This JSON line is the input to the status line program.